Claude Science, the research app Anthropic announced in beta on June 30, 2026, handles large analyses in three steps. Claude drafts a plan, it asks before reaching new resources, and it submits the job. The job goes to the compute that the lab already uses.